**Q: Where should the orchestrator for Claude Code self-hosted runners live once I apply the runner egress rule? Can it share a box with sessions?**

Keep it apart from sessions. Traffic from the orchestrator and its `spawn-runner` hook, which starts runners, skips the self-hosted Agent Proxy, so both need direct access to the Anthropic API. Run them on a machine that has no sessions. In Kubernetes, put them in a namespace that contains no runners. In either setup, place them outside what the runner egress rule selects, the rule that restricts runners' outbound traffic, and then grant them direct Anthropic API access there.